**Configure Third-Party Inference… for Bedrock Mantle**

**Developer > Configure Third-Party Inference…** opens the in-app configuration window where Claude Desktop on 3P is set up for Amazon Bedrock Mantle, Bedrock's Anthropic-native API surface. On an evaluation device:

1. In the **Connection** section, set **Inference provider** to **Bedrock Mantle**.
2. Fill in the connection fields in the credentials card.
3. Under **Models**, add at least one **Model list** entry.
4. Click **Export** to produce a `.mobileconfig` file for macOS or a `.reg` file for Windows.
5. Deploy the exported file with MDM.